**Decision guide: what to commit in your copy of the Claude apps gateway AWS Terraform example**

A copy of `examples/gateway/aws` from the anthropics/claude-code repository accumulates generated and downloaded files during deployment. Each of the following has its own rule.

**`.terraform.lock.hcl`: commit it.** The module's README recommends locking providers once, committing the lock file and dropping its line from `.gitignore`:

```bash
terraform providers lock -platform=linux_amd64 -platform=linux_arm64 \
  -platform=darwin_amd64 -platform=darwin_arm64 -platform=windows_amd64
```

The reason lies in `versions.tf`, which pins the aws and random providers by range only. With no committed lock, the registry hands out the newest in-range build. A lock covering every platform keeps hashes continuous across machines and CI and turns provider upgrades into diffs that can be reviewed.

**`rds-global-bundle.pem`: do not commit it.** This RDS CA bundle comes from `https://truststore.pki.rds.amazonaws.com/global/global-bundle.pem` and is baked into the gateway image, where it anchors trust for the database connection's `sslmode=verify-full`. Since AWS rotates it, download it whenever it is missing.

**`gateway.yaml`: already gitignored.** The committed template is `gateway.yaml.example`. The working copy must have every `REPLACE_ME` replaced, which a Terraform precondition enforces.

**Terraform state: never commit it.** It holds secrets, and shared use needs a remote backend.

**The module's own files.** Besides `versions.tf`, the module ships `variables.tf` with all inputs (defaults match `setup.sh`), `main.tf` with the resources, and `outputs.tf`, which reports the ALB DNS name and zone ID, image, roles and DB endpoint. `terraform.tfvars.example` is there to be copied to `terraform.tfvars` and edited.